**Duplicate Claude package entries from two update owners**

When both an MDM (device management tool) and the updater built into Claude Desktop for Windows register the app's package, the Claude package family ends up holding duplicate entries. Letting only one of them handle versions resolves it: setting the `disableAutoUpdates` policy to `1` gives the role to the MDM, and leaving it unset gives it to the app. This conflict is the usual cause of the message "The parameter is incorrect."